**Q: Surely Claude already knows which states allow non-competes. The claude-for-legal hiring-review skill just has it answer from memory, doesn't it?**

The instruction is the opposite. Step 3 of the hiring-review skill, in Anthropic's employment-legal plugin, tells Claude not to rely on prior memory of which states permit non-competes. Its reason is that enforceability has shifted in multiple states in recent years through legislation, agency action and litigation. Claude is to identify the currently operative rules for the employee's jurisdiction before advising.

Non-competes are only one of the restrictive covenants the step covers. The others are customer non-solicit, employee non-solicit, confidentiality/trade-secret and IP assignment. The skill says each type has its own rules, so Claude is told to note which specific covenant the offer contains.